**Q: Listing Claude API telemetry destinations: what order, and can I filter by workspace?**

The order is newest first, and a workspace filter is available. A telemetry destination is an OpenTelemetry destination registered for an organization through the Claude API's beta Telemetry Destinations endpoints. The list call is:

```
GET /v1/organizations/telemetry_destinations
```

It returns the organization's destinations with the newest one at the top. The filter is optional: a request can ask for only the destinations that cover given workspaces, which shows where the spans of those workspaces are set up to go.